`az identity create` makes the user-assigned managed identity that Entra Workload Identity on AKS requires for Claude API access. Read two values with `az identity show`. The Client ID goes in the Kubernetes service account annotation and is injected into the pod as `AZURE_CLIENT_ID`. The Object (principal) ID appears as the `oid` claim matched by the Anthropic federation rule.

```bash
az identity create \
  --resource-group <RESOURCE_GROUP> \
  --name claude-inference-identity \
  --location <LOCATION>

IDENTITY_CLIENT_ID=$(az identity show \
  --resource-group <RESOURCE_GROUP> \
  --name claude-inference-identity \
  --query clientId -o tsv)

IDENTITY_OBJECT_ID=$(az identity show \
  --resource-group <RESOURCE_GROUP> \
  --name claude-inference-identity \
  --query principalId -o tsv)
```